**Approval modes in the unified Claude experience**

Skip all approvals, Automatically approve, and Always allow are the approval modes that Claude Enterprise admins manage for the unified Claude experience, the merger of Chat and Cowork. Turning off all three makes Claude ask before calling a connector or using a linked computer, which is a computer that a member has connected through the desktop app. Shell and file work inside the cloud sandbox doesn't ask for approval, even with these modes off.